**We script all our infrastructure. Does connecting SPIFFE workloads to Anthropic force us through a web wizard?**

No. The same values that the wizard collects can be sent to Anthropic's Admin API instead.

Whichever route you take, Workload Identity Federation for a SPIFFE workload needs three resources: a federation issuer, which tells Anthropic how to get the trust domain's signing keys; a service account, which the workload maps to; and a federation rule, which matches the workload's token to that service account.

If you do want the guided route, the Claude Console creates all three for you. Open the Workload identity page at `platform.claude.com/keys/workload-identity`, click **Connect workload**, and choose **Custom OIDC**.